A game studio's build team wants Claude to reach their monitoring tool from #build-pipeline, and they ask their admin, Mateo, to set it up for that channel.

Claude Tag, Claude's Slack product, supports access at channel level. Mateo can add the access on the channel's page, or apply a bundle (a group of access items such as credentials) to the channel. Either way, the access reaches that channel.

He should first look at whether #build-pipeline is public. Access on a public channel reaches anyone who joins it. It can also carry over to public code channels started from it, which are Slack channels dedicated to one piece of work. If an engineer starts a public code channel from #build-pipeline to chase a single bug, the monitoring credential may be usable there too. Keeping the channel private is how Mateo confines the credential.